# Worked example: following `sales.csv` through the assistant-ui Managed Agents quickstart

The assistant-ui × Claude Managed Agents quickstart in anthropics/claude-quickstarts ships a sample file, `sample_data/sales.csv`, for checking that a fresh setup works.

A user drags the file onto the composer (the message input), picks *Summarize the attached spreadsheet*, and sends. The composer attaches it through `sessions.resources.add`, whose `mount_path` is an absolute path in the container. Left at its default, that path would be `/mnt/session/uploads/<file_id>`. The composer adds the filename, giving:

```
/mnt/session/uploads/<file_id>/sales.csv
```

If the user uploads another `sales.csv` later, the file id in the path keeps the two from colliding, and the basename keeps each path readable. The outgoing message carries a note with this exact path, and the announced string must always match the mounted one. When an upload succeeds but the agent can't find the file, that note holds the mounted location.

The thread should now show a file card, followed by an Allow/Deny gate on the first `bash` command. The quickstart's checklist suggests denying it once with a note to watch the agent adapt, then allowing the next command.

The user next asks *"Chart revenue by month."* The expected result is a card from the `show_chart` custom tool, rendered inline. Any file meant as a deliverable belongs in `/mnt/session/outputs/` so that it appears as a download chip.

The last check is persistence. Reloading the page mid-conversation should restore the history, the gates already settled, and the chat's title in the sidebar.